Real autonomy where risk is low, without granting it everywhere, was what Tennr VP Abe Griffiths said the company gained by drawing lines one Slack channel at a time. In the offer tool channel, Claude was meant to fix problems, modify code, skip pull request reviews and ship, a proactive posture that Griffiths considered wrong for a Product or Eng channel. Anthropic reported in September 2026 that the rollout was quick because Tennr confines protected health information (PHI) to a limited set of private channels, and that per-channel scoping made it easy to say yes to Claude Tag (beta).